Midway through a refactor, a backend developer sees a notice in her terminal that she is nearing her spending allowance, and she wants to know what comes next. When Claude Code on Google Cloud is used with the Claude apps gateway, a self-hosted service that enforces spend caps, it warns developers in the CLI as they approach their cap: first past 75% and again past 95%. These warnings are for developers, whereas Google Cloud Billing alerts are meant for admins. Once she reaches the cap, the gateway returns 429 until the period resets or an admin raises the cap. She can wait for the next period to begin or ask an admin for an increase.